**Will message threads survive our move to Microsoft Foundry?**

*So we prototyped a long-running coding agent on the Claude API, and message threads made our requests much smaller. Now the team is weighing Foundry, AWS and Google Cloud, and I'd hate to lose the feature.*

Microsoft Foundry has it. Message threads, which keep a conversation on the server for a short time so that each turn sends only new messages, are available through the Messages API on four platforms: the Claude API, Claude Platform on AWS, Claude Models on Google Cloud (Anthropic managed), and Microsoft Foundry. The status is beta on all four, and the required beta header is `message-threads-2026-08-12`. Match the offering names carefully when comparing: the AWS entry is Claude Platform on AWS, and the Google Cloud entry is the Anthropic managed one.